The proxy rule events of Claude Tag, named `ccr_agent_proxy_rule_created` and `ccr_agent_proxy_rule_updated`, report in the Activity Feed that a Bundle's domain entry was added or changed. Each describes the entry as it stands once the change has been made. "Proxy rule" in these names covers a domain entry and also the hosts and paths that get a Bundle credential. The feed records the events while the Compliance API is on, for edits made in claude.ai or through the Claude Tag API, a beta limited to Claude Enterprise organizations.